Each morning Lars runs a small program that prints a fresh access credential, then copies the result into his app settings by hand. His manager at the research institute also wants a ceiling on how much each desktop app consumes in a given period.

Claude Desktop's baseline managed configuration, listed under v1.3036.0 (2026-04-16), included keys for both requests. `inferenceCredentialHelper` is a string that names a helper script for credentials, and `inferenceCredentialHelperTtlSec` is an integer for the helper script TTL (time to live). For the ceiling there were two integers: `inferenceMaxTokensPerWindow` sets the max tokens per window, and `inferenceTokenWindowHours` sets the token cap window.

The institute's administrator deploys these MDM key names by plist or registry. She points `inferenceCredentialHelper` at Lars's script, gives it a TTL, and sets the token maximum along with the window that it covers.